# How to see what changed on a Claude Code agent proxy profile

An agent proxy profile has configuration of its own plus rules, and each rule decides the fate of the outbound session requests that match it. The Compliance API reports profile edits and new rules as separate activity types.

**1. Request both types.**

```http
GET /v1/compliance/activities?activity_types[]=ccr_agent_proxy_profile_updated&activity_types[]=ccr_agent_proxy_rule_created
```

Continue through the pages until `has_more` is `false`, then keep the activities whose `profile_id` (for example `capp_01HX...`) is the profile you care about.

**2. Read `updated_fields` on each profile update.** This optional array on `ccr_agent_proxy_profile_updated` names the configuration fields that the update included, such as `"display_name"` or `"github_installation_permissions"`.

**3. Read the plugin lists.** Plugins taken off the profile are in the optional `plugin_ids_removed`, which follows the rules of `plugin_ids_added`: sorted order and no more than 100 entries. Both can be empty even after a change if the organization uses customer-managed encryption keys or if that is not known, and `plugin_ids_incomplete` flags a list that may omit plugins.

**4. Identify each new rule.** A `ccr_agent_proxy_rule_created` activity gives the rule's `rule_id`, in the form `apr_01HX...`, and the profile it belongs to.

**5. Judge the rule's reach from three summary fields.**

| Field | Meaning |
|---|---|
| `path_pattern_count` | The number of path prefixes or regular expressions narrowing the rule; `0` means that every path matches. |
| `has_condition` | Whether a custom condition expression narrows matching beyond host name patterns, ports, methods and paths. |
| `injects_credential` | Whether a managed credential is added to the requests the rule allows. |

A rule showing `path_pattern_count: 0` and `injects_credential: true` is not narrowed by path patterns and attaches a managed credential to what it allows.